Forced tool use belongs to a trio of settings that Anthropic names as able to produce a 400 error on Claude Sonnet 5.6; the other two are prefill and sampling parameters. A request uses it when it obliges the model to call a tool and leaves no option to reply without one. Agentic tool use is among the typical uses of `claude-sonnet-5-6`, so the warning concerns the forcing of the call. The migration guide's "Request requirements," at https://platform.claude.com/docs/en/models/sonnet-5-6/migration-guide#request-requirements, document the setting for this model.